A junior associate has one night to produce a first draft of an argument for a motion, and she knows the partner will ask where each sentence came from. She uses the brief-section-drafter skill, a set of instructions for Claude in the litigation-legal plugin of Anthropic's claude-for-legal GitHub repository.

The skill tells Claude to cite everything, with one rule for facts and one for law. Every fact gets a record cite: a Bates number (the stamp on a produced document), a deposition page:line, or an exhibit. Every legal proposition gets a case cite with a pincite, which points to the specific page of the opinion. The skill's stated aim is a draft that is cited to the record and checkable. Her partner can therefore trace each assertion, and the skill says every cite still needs verification.